**Q: My script calls `claude -p '/code-review ultra'` like any other headless prompt, but no findings ever come out. What am I missing?**

That form doesn't wait. Where ultrareview (Claude Code's research-preview cloud code review) is available, `claude -p '/code-review ultra'` launches the cloud review and exits before the findings arrive. It can also stop without launching anything when the review would bill usage credits. Scripts should call the dedicated subcommand instead:

```bash
claude ultrareview
```

The subcommand starts the same review, blocks until it finishes remotely, and prints the findings to stdout, where your script can read them.